**How many agent definitions do three parallel reviews need?**

One. In a Claude Managed Agents (beta) multiagent session, the number of review passes depends on how often the coordinator spawns an agent and not on how many agents were created. A coordinator that wants three independent opinions on a code change sends an identical brief to three read-only reviewer threads. The threads run in parallel in the same container, each with a fresh context window, and only their reports come back. All three come from a single rostered agent, meaning one ID in the coordinator's `predefined_agents` list, because a rostered agent can be spawned many times.